A platform administrator enabled the sandbox's auto-allow mode for his team, and a developer now reports that Claude keeps requesting approval for shell commands while drafting a proposal. The administrator suspects the sandbox is misconfigured.

The behavior comes from Claude Code's plan mode, the permission mode where Claude researches and writes a plan before the work begins. If auto mode isn't available to the session, or the `useAutoModeDuringPlan` setting is off, every shell command outside the built-in read-only set prompts for approval. Having the sandbox's auto-allow mode enabled doesn't change that.

One kind of session is handled differently: an interactive terminal session with bypass permissions available, where planning commands can run unprompted. Otherwise, he should check whether auto mode is available and whether `useAutoModeDuringPlan`, which is on by default, has been turned off.